A freight route planner running on Claude Sonnet 5.6 resets its inactivity timer only when visible characters arrive. On hard multi-stop problems, the timer expires and the client disconnects before any answer appears, even though thinking summaries were requested.

The timer is watching the wrong signal. On Claude Sonnet 5.6 and Claude Opus 5.6, summaries don't stream while Claude thinks. A `thinking` block's summary, if the block gets one at all, arrives after its thinking ends. Until then, the sign of activity in the Claude Messages API stream is a `thinking_delta` event with an empty string:

```json
{
  "type": "content_block_delta",
  "index": 0,
  "delta": { "type": "thinking_delta", "thinking": "" }
}
```

The planner should count these empty events as progress and reset its timer on each one, so that the client doesn't time out. Its interface also shouldn't depend on every block having a summary.